A team letting Claude reach its private MCP servers may ask who keeps other parties out of the tunnel, who checks the organization's CA (certificate authority) certificate before a connection to its gateway is made, and who stops Claude from sending requests to tunnels the organization does not own. Each of these duties falls to Anthropic under the shared responsibility model of MCP Tunnels, which is in private beta. The customer holds a separate set of duties, such as securing its tunnel token.